The `AnthropicFoundry` client lets TypeScript code work with Claude on Microsoft Foundry, one of the platforms that the Anthropic TypeScript SDK supports. It is provided by a platform package of its own, `@anthropic-ai/foundry-sdk`, which has a different name from the main `@anthropic-ai/sdk` library. Add it to a project with npm:

```bash
npm install @anthropic-ai/foundry-sdk
```